Four generations of retired Sonnet models share a single migration target on the Claude API. Claude Sonnet 3 (`claude-3-sonnet-20240229`) left service on July 21, 2025. The two Claude Sonnet 3.5 versions, `claude-3-5-sonnet-20240620` and `claude-3-5-sonnet-20241022`, followed on October 28, 2025. Claude Sonnet 3.7 (`claude-3-7-sonnet-20250219`) stopped working on February 19, 2026, and Claude Sonnet 4 (`claude-sonnet-4-20250514`) on June 15, 2026. Whichever of the five IDs an application still sends, the request fails, and the model Anthropic recommends in its place is `claude-sonnet-5-5`.